Settings that one Claude model accepts are not always accepted by another, so a retry after a refusal can come back as a 400. The beta client-side fallback middleware forwards the original request's settings to the fallback model. Look at which field the error message names, then override it on the fallback entry, the list item for that model: another value replaces it, and `null` takes it out. For `thread_fingerprint_mismatch`, use the Message threads guidance in the client-side fallback reference instead.